An engineer at a delivery startup must reach customers by phone alert, browser alert, email and text message, and he keeps getting lost among the different consoles where keys and records are configured. The credentials skill of the OneSignal plugin for Claude Code is the guide for that part. It walks him through the console steps for five things: Apple APNs keys, Firebase Cloud Messaging, web push, email DNS records and SMS senders. Once he has followed those steps, the skill uploads the keys it can on his behalf. The upload covers the keys it is able to handle, so he should expect to carry out the guided console steps himself. Credentials is the second of the plugin's three skills, running after setup and before verify.